An integration engineer at a health plan is listing which outside lookups a new review workflow makes, and whether they run one after another or together.

For the Prior Authorization Review Skill in the anthropics/healthcare GitHub repository, the answer sits in its first stage, the Intake & Assessment subskill. It uses three required MCP connectors, each supplying one kind of data:

- The NPI MCP validates provider credentials, verifying providers via NPPES.
- The ICD-10 MCP validates diagnosis codes and retrieves their details in a single batch call.
- The CMS Coverage MCP searches Medicare coverage policies (NCDs and LCDs).

All three are called in parallel, which the skill requires "for optimal performance." The single batch call fits another of its rules: Claude should not call the ICD-10 MCP multiple times for the same codes. Claude is also instructed to display a notification before and after each call.